Which work-product header appears on outputs, and how features fall back, is driven across all skills of Anthropic's Corporate Counsel Plugin by three config sections: `## Who's using this`, `## Available integrations` and `## Outputs`. They are placed right after the first section of the config, as the template lays out. Claude is instructed to write them once Part 0 of the corporate-legal cold-start interview is finished, a skill published in the anthropics/claude-for-legal repository.